A developer maintaining an open-source date-parsing library wants Claude to fix small bugs in the repository and open pull requests. Her first Python draft tries to put everything, tokens included, into one agent definition. Managed Agents splits this work into two calls. `client.beta.agents.create` declares the GitHub MCP server and tools and carries no authentication. `client.beta.sessions.create` then attaches the vault holding the MCP credential and mounts the repository.

```python
import os

agent = client.beta.agents.create(
    name="GitHub Agent",
    model="claude-opus-5-6",
    mcp_servers=[{"type": "url", "name": "github",
                  "url": "https://api.githubcopilot.com/mcp/"}],
    tools=[
        {"type": "agent_toolset_20260401",
         "default_config": {"enabled": True, "permission_policy": {"type": "auto"}}},
        {"type": "mcp_toolset", "mcp_server_name": "github"},
    ],
)

session = client.beta.sessions.create(
    agent=agent.id,
    environment_id=env_id,
    vault_ids=[vault_id],
    resources=[{
        "type": "github_repository",
        "url": "https://github.com/owner/repo",
        "authorization_token": os.environ["GITHUB_TOKEN"],
    }],
)
```

Here `env_id` identifies an environment, the reusable template for the session's container, and `vault_id` identifies the vault. Both credentials enter at the session step.